`user.tool_result` provides the result of an agent-toolset tool execution to a Claude Managed Agents session (beta, Claude API). It is valid only on `self_hosted` environments, where the client, not the server, executes sandbox-routed tools. Before running a call, the client should check permission: either the call's `evaluated_permission` is `allow`, or a `user.tool_confirmation` event has allowed it.

```json
{
  "events": [
    {
      "type": "user.tool_result",
      "tool_use_id": "<id of the agent.tool_use event>",
      "content": [{ "type": "text", "text": "Build succeeded." }]
    }
  ]
}
```